**Starting an empty project for a Kotlin MCP weather server**

To get a fresh Kotlin application ready for a Model Context Protocol (MCP) server, a developer has two routes. One is the project wizard in IntelliJ IDEA. The other uses the terminal: create a folder with `mkdir weather` on macOS or Linux, or `md weather` on Windows, and enter it with `cd weather`. The command that then sets up the project is `gradle init`, where the choices to make are Application for the project type and Kotlin for the language.